**Preview features missing from a cloud client**

Kenji's logistics company reaches Claude through cloud-specific clients in PHP rather than the default one. When he tries to call a preview feature from his Foundry code, the entry point he expected is not on the client. A colleague on the training team has separately asked whether course sign-ups can be handled from the same codebase.

One upgrade addresses both. Version 1.24.0 of the Anthropic PHP SDK (2026-12-21) added `beta` to the Foundry client and to the Bedrock Mantle client, so Kenji finds `beta` on either of them from that version on. The same release added API support for Academy enrollments, which is the resource his colleague should look at. Kenji updates the SDK to 1.24.0 or later for both purposes.